**Generate Diagnostic Report shows the `forceLoginOrgUUID` value**

Generate Diagnostic Report is a menu item in Claude Desktop, reached through Help > Troubleshooting > Generate Diagnostic Report. It lets an administrator check the value the app read for `forceLoginOrgUUID`, the policy key on Team and Enterprise plans that limits login to listed organizations. Because the app reads that key at launch, quit and reopen Claude Desktop after a change before checking the report.